Claude in Chrome (the browser extension) and Claude Cowork are managed separately in Team and Enterprise organizations. Enabling Claude in Chrome lets users use the extension. Whether Claude can use that extension from within Cowork is decided by a separate capability setting. In addition, the extension still has to be deployed to, or installed in, each user's browser.